**Q: How can I tell from a Claude API Skill object whether it's one of ours or one that Anthropic published?**

Look at `source`. On a Skill object in the Claude API, `source` is an object, and its `type` field states where the Skill comes from. There are four possible values:

- `"custom"`: the platform user authored it, and it is private to their workspace.
- `"anthropic"`: Anthropic published it, and it is shared and read-only.
- `"anthropic_example"`: it is a sample Skill published by Anthropic.
- `"plugin"`: it was resolved from an installed plugin.

Since `source` is an object and not a plain string, read `source.type`. A Skill that you wrote appears like this:

```json
"source": {
  "type": "custom"
}
```